A brand manager has a style guide that took years to refine. She fears that automated replies to customers will sound generic, because the tools she has tried offer only a dropdown of tones.

Kodif, a customer support automation platform that runs Claude in Amazon Bedrock, handles this through customizable personas. A persona here is the voice that the AI adopts when writing to customers. Instead of choosing a simple preset like "friendly" or "supportive," a company using Kodif can provide detailed brand instructions, so that its communication stays consistent.

According to Anthropic's Kodif case study, Claude's ability to understand and maintain brand voice in this way set it apart for Kodif, beyond accuracy. With Kodif, the brand manager would write out how her company speaks as detailed instructions and would not have to reduce it to one adjective.